**What the Admin API's project tag endpoints leave out**

The Admin API endpoints for Claude Enterprise project tags (beta) read and set labels such as `cost_code` on a claude.ai project, but they offer no list of projects. The caller supplies a project ID obtained elsewhere. Where to look for it depends on the kind of project: a classic project, which bundles chats, or a project in the new projects experience, which is one ongoing conversation.